**Why nothing runs after forking a session**

Forking a conversation in the Claude Agent SDK for Python produces no reply, because the result is just a transcript file on disk. `fork_session()` (v0.1.51 and later) copies a session's history and returns the new ID, and its job ends there. Getting the agent to pick up that history and keep talking takes one more step, which is setting the fork's ID as the `resume` field of `ClaudeAgentOptions` and running `query()` with those options.

```python
options = ClaudeAgentOptions(cwd=project_dir, resume=fork.session_id)
async for msg in query(prompt="Try another approach.", options=options):
    ...
```

`fork` is the object returned by `fork_session()`.